Before touching any code, the developer of a ski resort's snow report writer lists two values that a Claude API request must carry. Neither is documented, so neither has a typed field in the Anthropic Go SDK. One belongs in the URL after the question mark, and the other belongs in the payload.

The destination decides the tool. `option.WithQuery()` adds an undocumented parameter to the query string. `option.WithJSONSet()` adds one to the JSON body. Both come from the SDK's `option` package of request options, which can be given to the client or to an individual request.

The URL value therefore goes through `option.WithQuery()`, and the payload value is set with a path and a value:

```go
// params is an anthropic.MessageNewParams value; the path is a placeholder
message, err := client.Messages.New(context.TODO(), params,
	option.WithJSONSet("some.json.path", map[string]string{"my": "object"}),
)
```

The first argument to `option.WithJSONSet()` is a path in sjson syntax.